Teams that run Jira or Confluence on self-hosted Atlassian Data Center can't connect it to Claude Tag through the **Jira & Confluence** entry. Data Center expects a personal access token in a Bearer header, and that entry doesn't cover it. When the environment is Anthropic-hosted, the instance also has to be reachable over the public internet. For this case, and for other Atlassian setups outside what the entry covers, the option to use is a custom connector; for Data Center, set it to **Bearer** and list your hostname in **Allowed websites**.